**Our Claude Platform workspace uses Anthropic-managed storage and everything there is encrypted. I assumed that already counts as Enterprise Frontier Safeguards. Can we skip creating a bucket?**

No. Enterprise Frontier Safeguards (EFS), the beta Zero Data Retention offering for eligible organizations using Claude's most capable models, requires a bucket that you own. A workspace that sits on Anthropic-managed storage is not on EFS.

Encryption doesn't change that answer. With Anthropic-managed storage, Anthropic holds encrypted copies of the workspace's prompts and responses, and that is the reason the workspace falls outside EFS. Under EFS, Anthropic doesn't retain prompts and responses, and the encrypted data goes to a bucket in your cloud account.